**Q: If we try the Prior Authorization Review Skill and it recommends something I disagree with, what are my options? And who owns the final call?**

The payer organization owns it. The disclaimers for the Prior Authorization Review Skill, part of Anthropic's Claude for Healthcare plugin, say that the skill generates draft recommendations only and that "The payer organization remains fully responsible for all final authorization decisions." Every AI-generated recommendation has to be reviewed and confirmed by appropriate professionals before it becomes a final decision. When you disagree, you are not bound by the draft: users may accept, reject, or override any recommendation, with documented justification.